The maker of a chess coaching app hopes to delete her chat-history table, since Claude's servers now seem to remember each lesson. She looks into how the data is held.

The memory comes from message threads, a Messages API beta (header `message-threads-2026-08-12` on every request). The API holds a thread in memory, encrypted under a server-managed key, and never writes it to durable storage. It deletes the thread no more than 1 hour after its last use, and the thread expires 5 minutes after its last request. No API lists, reads or deletes one. Her table stays, because replaying a lost thread requires her own copy of the conversation.

Message threads are not eligible for ZDR (zero data retention). Using them does not affect the app's use of other ZDR eligible features.